A feasibility analyst is helping to plan the protocol for a new clinical trial. The team has set a target for how many patients to enroll, and her manager asks which locations are likely to fit that target. She wants a prediction now, while the protocol is still being planned.

The tool for this is Predictive Site Ranking, part of Medidata's MCP, which the Claude marketplace on claude.com lists as the Medidata plugin. According to Medidata's listing, Predictive Site Ranking enables Intelligent Trials customers to predict which clinical trial sites align with enrollment goals during protocol planning. It does so by ranking the sites.

The listing describes the capability for Intelligent Trials customers specifically, so her first step is to confirm that her organization is one. The plugin itself is added with the "Add to Claude" link on the Medidata marketplace page.